**cognee-search**

`cognee-search` is the skill in the Cognee Memory plugin for Claude Code that searches Cognee memory on explicit request. It is not needed for routine lookups of session memory, because the plugin's hooks (actions that run at set events) already search that memory automatically on every prompt. Explicit use is intended for tasks such as searching the permanent knowledge graph or running a search filtered by category.